Signing up on the AWS Console's service page for Claude Platform on AWS triggers a lookup against your account. If the AWS Console finds an associated offer, it shows a prompt to accept that offer in AWS Marketplace. What it is searching for is called a private offer, and your Anthropic account representative is the person to ask about its terms.